**We archived an environment that a nightly deployment still used. Will a webhook show the fallout?**

Watch for `deployment.paused`. A Claude Managed Agents deployment pauses automatically when a scheduled run fails with an unrecoverable error, and an archived environment is one such error, as is an archived subagent. Recoverable failures, rate limits included, leave the deployment unpaused. The same event also fires when someone pauses the deployment by request.

The complete set for scheduled deployments (webhooks are in beta) is `deployment.created`, `deployment.updated` for property changes such as a new schedule, `deployment.paused`, `deployment.unpaused` for when the schedule resumes, `deployment.archived` and `deployment.deleted`. All but the last can be followed by a `GET` on the deployment.